A custom worker built on the Environments Work endpoints for self-hosted Claude Managed Agents (beta) takes on what the Python, TypeScript, and Go SDK workers do. It acknowledges each work item, sends heartbeats, and downloads the agent's skills. At the end, it stops the item. These duties are not the complete list, and the SDK worker code serves as a reference.